The clearance skill in Anthropic's ip-legal plugin (claude-for-legal repository) runs a knockout check on a proposed trademark, looking for intrinsic bars such as the mark being generic, descriptive, deceptive, geographic or a surname. When that check finds knockout issues, the skill's recommended next steps offer two paths: reframe the mark, or accept the descriptiveness bar and plan for secondary meaning over time. The skill also says to route the mark for attorney review before adopting it.